A solutions engineer wants Anthropic's sample Claude Tag gateway running on her laptop before an afternoon walkthrough, and a teammate would prefer a container.

The anthropics/claude-tag-wif-gateway-sample repository supports both. Locally, she installs `requirements-dev.txt` into a Python virtual environment, copies the example config, edits it with real values (the example's IDs are deliberately fake) and starts the server on port 8000:

```bash
python3 -m venv .venv && .venv/bin/pip install -r requirements-dev.txt
cp config.example.yaml config.yaml
.venv/bin/python -m uvicorn gateway.main:create_app --factory --port 8000
```

Her teammate builds the Docker image, mounts `config.yaml` read-only at `/app/config.yaml` and passes downstream credentials as environment variables with `-e`:

```bash
docker build -t claude-tag-gateway-sample .
docker run -p 8000:8000 \
  -v "$PWD/config.yaml:/app/config.yaml:ro" \
  -e EXAMPLE_API_TOKEN=... \
  claude-tag-gateway-sample
```

It remains unsupported sample code, to be reviewed before any production use.